`inferenceBedrockSsoStartUrl` is the string key, available since version 1.6259.0, that enables in-app AWS sign-in for Amazon Bedrock in Claude Desktop on 3P (third-party inference). This kind of sign-in needs no AWS CLI. The key takes a URL such as `https://d-xxxxxxxxxx.awsapps.com/start` and is not set alone: the SSO region (`inferenceBedrockSsoRegion`), the SSO account ID (`inferenceBedrockSsoAccountId`) and the SSO role name (`inferenceBedrockSsoRoleName`) are set with it.